**Q: I've run plenty of agent pipelines, and for a production port I'd put the biggest Claude model on every task. Isn't that what Anthropic recommends?**

Anthropic advises against it. Its July 2026 best practices for code migrations with Claude Code say not to use the largest model for everything, because token spend concentrates in the loops, which should be designed deliberately. According to Anthropic, smaller models handle the high-volume implementation fan-out well, meaning the many parallel agents translating files. The largest model should be saved for reviewers and for anything that writes rules other agents will follow. Mike Krieger, for example, used Claude Sonnet when he fanned out 12 subagents for his main Python-to-TypeScript migration.